An in-house lawyer using the litigation-legal plugin from Anthropic's claude-for-legal repository works entirely from practice-level context, without per-matter separation. A private-practice user gets that separation switched on during cold-start setup. It can also be enabled by editing the `## Matter workspaces` part of the practice-level CLAUDE.md. The feature in question is matter workspaces, and its default state is off.